Shifting production traffic from an existing Anthropic organization to Claude Models on Google Cloud (Anthropic managed) calls for a check of the new offering's rate limits first. If those limits leave too little capacity for the traffic you plan to send, you can request higher ones, and the offering's rate limits information is where to look for that. Even though Google Cloud handles access and billing for this Anthropic-run Claude API, the support channel for rate limit matters is Anthropic Support.